**Which IDs `project_ids[]` accepts, and how many**

`project_ids[]` accepts 1–10 IDs on the Claude Compliance API remote session list (Claude Enterprise). Each must be a project in the new projects experience, which List projects marks with `is_coordinated` set to `true`. Together, the projects can hold up to 5,000 sessions. The filter can't be sent with `user_ids[]`, and the request must cover exactly one organization. A violation of any rule returns a 400.